A board-game rules helper treats every reply from the Claude Messages API as finished text. Some answers break off mid-word, others halt early at a marker the developer chose, and others ask for a rulebook lookup that never runs. The response's `stop_reason` field, which says why Claude stopped generating, tells these apart. `max_tokens` means the output hit the request's `max_tokens` limit and was cut off. `stop_sequence` means Claude emitted one of the strings in `stop_sequences`. `tool_use` means Claude is calling a tool that the app must run. In Python:

```python
if response.stop_reason == "max_tokens":
    print("Truncated: raise max_tokens or continue")
elif response.stop_reason == "stop_sequence":
    print(f"Stopped at {response.stop_sequence}")
elif response.stop_reason == "tool_use":
    print("Run the tool and return its result")
```

Requests that enable Resumable Messages (beta) follow that feature's own steps for `max_tokens` and `tool_use`.